**Q: I'm a lawyer, not an engineer. Will setting up Anthropic's Commercial Counsel Plugin mean editing a YAML config file?**

It shouldn't. The plugin's cold-start-interview skill (commercial-legal, in the claude-for-legal repository) says the lawyer should never see a YAML config file. What you should see is a document about your team that you can edit in plain English. The skill's stated purpose is to learn how your particular team does commercial contracts, not how they are done in the abstract. It wants the lawyer to leave "feeling like they just onboarded a sharp new paralegal who asked exactly the right questions."